Before trusting a progress display for her ski-resort lift-ticket system's review bot, Anneke needs to know which phases a big request normally passes through. The bot is built on Claude Platform's Python orchestration mode example, which runs `claude-opus-5-6` at `xhigh` effort and grants standing consent to fan work out to subagents.

With the mode on and a substantive task, the expected sequence has three stages:

1. The model scouts the task with a few bash commands.
2. It dispatches the Workflow tool, the example's fan-out tool, without being asked.
3. It synthesizes the subagents' reports into one final answer.

Her display can label those stages as scouting, fan-out and synthesis. An unprompted Workflow call is intended behavior here. Trivial or conversational requests stay solo, so they skip the fan-out. The bash commands run on the host with no sandbox.